**I heard that collapsing an agent's tool loop into a single batch call halves the cost with no downside. Is it just a setting to flip?**

The cost figure has a basis, but the rest is mistaken. In the worked example in Anthropic's cookbook, flattening a tool loop into one Claude API batch request, by pre-fetching its inputs up front, ran at roughly half the cost of the interactive configuration.

No parameter does this for you. Flattening is an architecture decision, and it changes how the model reasons. In that same example, the flattened run held its pass rate less firmly. Cache hits inside a concurrent batch are also best-effort. Treat the result as directional, and measure both cost and pass rate on your own evaluation set before switching.